Getting a Claude Enterprise MCP tunnel client onto the network's HTTP forward proxy, after its `doctor` report left the proxy unnamed in the `path` lines for a `relay.anthropic.com` hostname, means giving the client the proxy's address and clearing any exclusion for that hostname. The exclusion to delete is a matching `NO_PROXY` entry. Once both edits are made, apply the change and repeat `doctor` to confirm the result. If the stack was installed with Helm, the key that holds the tunnel client's proxy address is `tunnel.client.extraEnv`.